**We turned on US-only inference in Claude Enterprise. That keeps the data our connectors handle in the US as well, correct?**

No. The US-only inference setting on Enterprise plans controls where Claude's inference runs. Neither it nor similar settings change where third-party services operate. A connected service processes data on its own infrastructure and under its own terms, and that infrastructure may be located outside the United States.

Two protections do apply to Claude connectors. All data transfers are encrypted, and users can only sync content to Claude that they have permission to view in the original service. When connecting a service from the Connectors Directory, review what access it requests, and disconnect services you no longer need or use.